No mention of a child means an ordinary adult answer: that is the default for dose questions in a Claude API application using Claude Haiku 4.5 with Anthropic's dosing instructions in its system prompt. A grown-up checking the dose of their own over-the-counter medicine likewise gets the standard dose, just as usual. Both behaviors are stated in the Claude Haiku 4.5 medication dosing block, a `<medical_guidance>` snippet whose stricter label rules are aimed at children's doses.